September 1, 2026 (UTC) is the cutoff for one withholding rule on members' personal preferences. Anyone who began moving their account's data into an organization before that date counts as having set neither "Instructions for Claude" nor Cowork "Global instructions", whether or not the move completed. The Claude Compliance API applies this rule on its beta endpoint `GET /v1/compliance/organizations/{org_uuid}/user_preferences`, which withholds both values for those members.